**My understanding is that anybody with a Claude account, in any country, can switch on the Function Health connector. Is that right?**

No, availability is narrower than that. The Function Health connector is available to Claude Pro, Max, and Ultra users in the United States, so both your Claude plan and your location matter. It is also meant for Function members, specifically those who want to ask health questions in Claude, and connecting it requires logging in with your Function credentials. If you are a Function member in the United States on Pro, Max, or Ultra, you can connect it from Settings > Connectors in Claude.ai or the Claude Desktop App.